**Serving each Claude Desktop user their own configuration over HTTPS**

An organization can have Claude Desktop fetch its managed configuration from a service that the organization runs. The app calls a self-hosted HTTPS endpoint, the endpoint checks who the user is against the organization's identity provider, and it answers with a JSON object holding that user's settings. Claude Desktop calls this kind of endpoint a bootstrap server, and the organization is the party that hosts it.